**How can my script find out which model and tools a `claude -p` run started with?**

Read the `system/init` event. When you run Claude Code non-interactively with `claude -p` and `--output-format stream-json`, each output line is a JSON object representing an event, and `system/init` reports the session metadata, including the model, the tools, the MCP servers, and the plugins that loaded.

```bash
claude -p "Explain recursion" --output-format stream-json --verbose --include-partial-messages
```

It is the first event in the stream unless startup events precede it, such as plugin install events or events from a `SessionStart` or `Setup` hook. For that reason, have your parser look for the `system/init` event itself and not simply take line one.